Default effort is the value that the effort parameter takes on the Claude API when a request does not set it; effort steers how much a model thinks. The default is `high` for Claude Fable 5.2 and `medium` for Claude Opus 5.6, Claude Sonnet 5.6, and Claude Haiku 5.5. Where a Claude model is listed without any default effort value, that model does not support the parameter.